None of the details you supply about a customer end up inside the identifier that you attach to that customer's Claude API requests. Anthropic assigns the value at the moment you create a profile for the end customer, meaning someone who uses Claude through your product or platform. Reading the value reveals nothing of what you entered, because a user profile ID is opaque.